`effort` has five levels in the Claude Messages API. Ordered from least thinking to most, they are `low`, `medium`, `high`, `xhigh`, and `max`. The parameter steers thinking depth in adaptive thinking mode (`thinking: {"type": "adaptive"}`), where Claude determines when and how much to think and no token budget is given. It belongs in `output_config`, not in `thinking`:

```json
{
  "thinking": {"type": "adaptive"},
  "output_config": {"effort": "medium"}
}
```

Support for `xhigh` and `max` differs by model, so confirm that the chosen model accepts them before using either.